**Microsoft Foundry and Claude tracing**

*Claude on Microsoft Foundry: OTel spans, yes or no? Any catches?*

Yes for the Messages API, with one limit to know about. Microsoft Foundry supports OpenTelemetry (OTel) tracing of Messages API requests, and no model is excluded. The limit concerns Managed Agents, which is not listed as supported for tracing on Foundry. A span, in OpenTelemetry terms, is a single step within a trace, such as a model request or a tool use. Foundry's coverage is the same as that of Amazon Bedrock, Amazon Bedrock (bedrock-runtime) and Claude Models on Google Cloud (Google managed), all of which list only the Messages API.